**MEPAR**

MEPAR stands for Money Forward Engineering Productivity AI Research. Money Forward, a Japanese financial software company, launched it with the mission of ensuring that every engineer gets a productivity boost. According to Anthropic's Claude Code case study, the evaluation process within MEPAR ran trials with small groups of engineers, and only tools that received strong feedback were rolled out. Each trial had a public channel where members exchanged thoughts and shared how they were using the tools.